A security analyst maintains an inventory of the tools his team uses and notes which model powers each one. He is updating the row for Anthropic's scanning product and needs the model name after the latest release.

The entry for Claude Security should read Claude Mythos 5.2. When Anthropic announced Claude Fable 5.2 and Claude Mythos 5.2, it stated that Claude Security "now scans with" Mythos 5.2. The analyst may also want to record how the two names relate: Mythos 5.2 is the same model as Fable 5.2, offered for organizations in Anthropic's Cyber and Life Sciences Verification Programs. His note can therefore say that Claude Security began scanning with Claude Mythos 5.2 as of the Fable 5.2 and Mythos 5.2 release.